The `models` field of an entry returned by `GET /v1/organizations/rate_limits`, the Claude API's beta List Organization Rate Limits endpoint, is an array of strings or `null`. As an array, it gives the model names, aliases included, that the entry's limits apply to. It is `null` whenever `group.type` is anything other than `"model_group"`. Only models the organization has access to are listed, which means two organizations can see different lists.